Customer OAuth tokens from the Linked billing code exchange (beta, Claude Platform) play no part in requests that you bill as your operator service account. Those requests authenticate as the service account and name the customer through a user profile ID. The tokens are still worth saving for two reasons: the exchange returns them a single time, and they're required if you use a separate credential for each customer.